The Messages API and Managed Agents both offer Claude's web fetch tool, for all models, on three platforms: the Claude API, Claude Platform on AWS, and Claude Models on Google Cloud (Anthropic managed). The tool retrieves webpages and PDF documents. A Messages API request enables it with a `web_fetch` entry in `tools`. In Managed Agents it belongs to the agent toolset and is on by default once that toolset is added, without `max_uses`, `citations` or `cache_control`.